**An expected `404` from a hosted identity provider**

A developer whose Claude connector uses Okta, Auth0, Keycloak, Supabase Auth or Microsoft Entra may see a `404` at the RFC 8414 path `/.well-known/oauth-authorization-server`. This is normal if the alternative endpoint gives `200`, since Claude needs authorization server metadata from just one of two locations. These providers, like most hosted ones, publish only the OpenID Connect Discovery 1.0 document. After trying the RFC 8414 path first, Claude falls back to that document at `/.well-known/openid-configuration`.